A developer on a game studio's tools team wants his build assistant's status line to describe the step that is running right now. His code checks for that wording once, when an item is added, and under a single spelling.

In Python Agent SDK todo tracking, the label for an active task is `activeForm`. A tracker reads it from the input of both `TaskCreate`, which adds a todo, and `TaskUpdate`, which changes one, and it accepts either `activeForm` or `active_form`:

```python
active = block.input.get("activeForm") or block.input.get("active_form")
```

Here `block` is the `ToolUseBlock` for the call. On `TaskCreate` he stores the value alongside the `subject`. On `TaskUpdate` he overwrites the stored label only when `active` is set. The two tools are provided by default on Claude Opus 4.7, Claude Sonnet 4.6, Claude Haiku 4.5 and earlier models; every other model needs the session opted in.